**Q: Before our key rotation, I'd like to flag any Claude API keys that will keep working indefinitely. How do I spot them from Python?**

List the keys with the Admin API and check `expires_at`. The field gives when a key expires, and it is `null` for a key without an expiration, which Python shows as `None`:

```python
import anthropic

client = anthropic.Anthropic()

for api_key in client.organization.api_keys.list(limit=10):
    if api_key.expires_at is None:
        print(f"{api_key.id}: {api_key.name} ({api_key.status})")
```

The example omits `workspace_id` on purpose. A key scoped to the organization isn't returned under any `workspace_id` filter, while the unfiltered list includes every Developer API key that your credential can list. Pass `status="active"` to restrict the check to active keys. The loop fetches further pages by itself.